Claude Code Setup, a plugin in the Claude marketplace on claude.com, sorts its recommendations into five categories of Claude Code automation. These are MCP servers, skills, hooks, subagents and slash commands. After examining a project's structure, dependencies and patterns, the plugin suggests the integrations within those five categories that are most valuable for the codebase it analyzed.